**My client has to talk to both old handshake-style MCP servers and new ones. How can it tell which kind it's connected to?**

The method depends on the transport. Model Context Protocol (MCP) revision `2026-07-28` distinguishes modern servers (per-request metadata, `2026-07-28` and later) from legacy servers (an `initialize` handshake, `2025-11-25` and earlier). On stdio, your client probes with `server/discover` and falls back to legacy behavior on any error that is not a recognized modern error. On Streamable HTTP, it attempts a modern request and, if a `400 Bad Request` comes back, inspects the response body before falling back. Reading the body is necessary because a recognized modern error such as `UnsupportedProtocolVersionError` shows that the server is modern, in which case the client retries with a supported version.